pitch-deck-story, a skill in the Presentations & Slides Design - Automations.app plugin on the Claude marketplace, handles investor pitch decks. The listing states that it can build such a deck or revise one. Its description names six elements for the pitch: a coherent proposition, evidence, market, business model, milestones and a precise ask.